Some blockchain questions call for an analytical answer that can be defended, and a single lookup does not provide that. The Allium plugin in the Claude marketplace has a component meant for those tasks, whether the subject is a wallet, a market, a protocol or an onchain entity. The listing names that component `allium-investigation`.